Live media from a Zoom Video SDK session reaches a backend through Realtime Media Streams (RTMS) with a Video SDK App. The payload ID here is `session_id`, not the `meeting_uuid` used by meetings and webinars. In the partner-built Zoom plugin's `zoom-rtms` skill, the webhook events that mark the start and stop of such a stream are `session.rtms_started` and `session.rtms_stopped`.